**How to Draft a Monthly Financial Review with Claude Cowork, Following Alice Fong's Method**

Alice Fong of Anthropic's corporate finance and strategy team described this routine in May 2026. Anthropic's monthly financial review is a Google Doc with one tab for each month, structured as a variance analysis against forecast, meaning an account of how far results differed from the forecast and why.

1. **Give the review its own project.** Fong keeps one Claude Cowork project for the monthly review and another for the board deck. The two audiences call for different tone and conventions, so the memory in each project differs too, and Claude generates content accordingly.
2. **Build up context as it appears.** Fong says Claude Cowork works because it sees the context she sees, including documents, local files, email and Slack. Google Workspace and Slack connectors pull decisions and reasoning from docs, email and Slack. When a document matters, she commits it to project memory.
3. **Capture decisions from long threads.** When a cross-functional thread reaches a decision, she has Claude pull out the conclusion and the reasoning so that both are on hand the next time the topic surfaces in a board cycle.
4. **Add the month's numbers.** Drop the relevant financial table from the model into the doc and link the supporting context.
5. **Ask for a first pass in the established voice.** Fong's pattern is "revenue was A versus B, off by C%, driven by D."
6. **Reference the prior month's document.** Fong holds that consistency of voice from month to month matters as much as the numbers, and she says Claude achieves it when she points to the previous month.
7. **Edit.** Claude's text is a first pass, and Fong revises from there.